# Troubleshooting: Requests That Fail After Switching from Claude Opus 5.5 to Claude Opus 5.6

Each entry describes a request that Claude Opus 5.5 could accept and that `claude-opus-5-6` rejects.

**A 400 error on the Claude API, or a 403 error on Google Cloud.** Check data retention. Claude Opus 5.6 needs 30-day retention unless your organization is eligible to use it with zero data retention (ZDR), a condition that Claude Opus 5.5 doesn't have. On Claude Models on Google Cloud (Google managed), the 403 continues until you turn on data sharing. If you use Legacy ZDR or a cloud platform, find out whether you must turn on retention.

**A 400 error from a computer use agent.** Look for `computer_20251124` in your tools. Claude Opus 5.5 accepts it on Amazon Bedrock, and Claude Opus 5.6 refuses it. Adopt the `computer_toolset_20260801` toolset and revise your agent loop to match.

**A 400 error when using the MCP connector.** Inspect the server name. A name like `localhost:8080` is rejected because of its colon. Short names built from ASCII letters, digits, hyphens and underscores are safe as they are. Test anything else, and rename the server if the API rejects the name.

**An error on a request with `speed: "fast"`.** Fast mode may be unavailable for that Claude Opus 5.6 request, in which case the setting returns an error. Confirm availability, and update the requests that ask for it.

**An error on a batch request with a large `max_tokens`.** The `output-300k-2026-03-24` beta header lifts the batch output limit on Claude Opus 5.5 but does nothing on Claude Opus 5.6. Lower `max_tokens` (`maxTokens` in Java and PHP, `MaxTokens` in C# and Go) to within the standard limit.